**Are prompts and outputs kept by default?**

No. Anthropic's default for the Claude API is not to retain conversation content, a term that covers both the prompts a customer sends and the outputs Claude returns. One exception depends on the model being called. For certain models, a 30-day retention period is required unless the organization qualifies to use them with zero data retention. Anthropic calls these Covered Models.